**Design note: governance defaults for a Claude Security rollout**

*Context.* The engineering organization is adopting Claude Security, the beta capability on Claude Enterprise plans that scans repositories for vulnerabilities. Work is grouped into projects, each with an owner. This note records three defaults and the product behavior behind each.

*Default 1: the engineering custom role lists both capabilities explicitly.* Members on a custom role can use the product only if the role carries **Claude Security** together with **Claude Code**. Relying on the "All generally available" setting would fail, since that setting doesn't include Claude Security while it remains in beta.

*Default 2: every project has a second member with the Full role.* Full is the sharing role that manages findings, settings, and access. If an owner is removed from the organization, a Full member inherits the project. Without one, it goes to the Primary Owner or an Owner of the organization, private or not. Whoever inherits it can read the findings even for repositories they lack access to on GitHub, so the successor should be chosen deliberately.

Offboarding also needs a check for paused projects. These don't change hands on removal: the old owner stays in place until scanning resumes or a person holding the "Manage all projects" permission makes the transfer.

*Default 3: spending is capped and reviewed.* Claude Security accepts its own separate spend limit, which is set before the rollout begins. Project leads open Usage in their project's settings, where month-to-date and daily costs are shown.